**I'd like to trial `alwaysStartWithDefaultModel` for a few weeks, but I'm worried it will wipe everyone's saved preferences. Will it?**

It won't erase them. In Claude Desktop on third-party (3P), setting `alwaysStartWithDefaultModel` to `true` starts every new chat, task, and Code session on the default model at its starting effort level instead of on the user's last choice. When you turn the setting on, Claude Desktop keeps the model and effort choices that users saved earlier. If you turn it off after the trial, those earlier choices apply again, and users' new conversations and sessions start from them.